**Python's `round()` in the Claude API image resize calculation**

Python's `round()` sends exact halves to the even neighbor, and the Claude API rounds the same way when it calculates the size of a downscaled image. In a Python function that predicts the resized size, the rounding appears where height is derived from a candidate width `w` and the aspect ratio. Anyone porting such a function to another language must keep this behavior.

```python
round(2.5)  # 2
round(3.5)  # 4

def height_for(w, width, height):
    aspect = width / height
    return max(round(w / aspect), 1)
```